IAM permissions for the IAM principal, access granted to the organization, and the Admin role form the checklist to clear first on Claude Platform on AWS. After that, the Claude Console carries the process from cloud resources (buckets and keys), through enabling a workspace, to a final check. The governing terms are those of the customer's agreement with Anthropic, for instance the Commercial Terms of Service, the Service Specific Terms, and the Internal use only terms. All of this describes the beta release of Enterprise Frontier Safeguards.